**Knowing when events were skipped**

Hana's agent reacts to new support emails that an MCP server delivers by webhook. She planned a nightly job to count messages and guess whether any went missing between subscription refreshes.

The MCP Events extension (SEP-3415, 2026-10-05) gives her a direct signal. When the server detects a gap between refreshes, it POSTs a signed control envelope to the callback URL:

```json
{"type":"gap","cursor":"<fresh>"}
```

The endpoint must forward this envelope to the client by the same channel as events. The client then does two things. It persists the new `cursor`, the opaque, server-defined position that lets a client resume. It also treats the envelope as `truncated: true`, the extension's signal that events were skipped, so the code Hana wrote for a truncated result handles this message too.